**Runbook: an axt-verify signature failure around a key rotation**

Anthropic signs the checkpoints of the Access Transparency transparency log (beta, Claude Platform) with keys it lists in a table of published key fingerprints. `axt-verify`, the open-source verifier, carries one or more of those keys inside each release and never asks the API which one to trust. A rotation therefore means installing, on the switch date, the release that carries the new key.

If a run exits with status `1` over a checkpoint signature, work through these steps:

1. Collect the hashes from the output. `axt-verify` lists the key hash of every signature on the served checkpoint, plus the hash of the trusted key whose signature is missing or invalid. Each is 8 hex digits.
2. In the published fingerprints, find the ECDSA key listed as signing on the date of the run. On a planned rotation's switch date, that is the old key or the new one, whichever the checkpoint names.
3. If the checkpoint carries that key's hash while `axt-verify` trusts a different ECDSA key, install the release with the signing key.
4. Treat every other outcome as a security finding, including a hash absent from the published list.

Checkpoints signed from February 5, 2027 show one more hash, belonging to the ML-DSA-65 key. Do not blame the failure on it unless your release has that key built in.

Saved checkpoint files follow a related rule. A file passed with `--from` fails with status `1` when its signature does not verify under the ECDSA key built into the release. A `--from` or `--from-trusted` file also fails if its origin is not your organization's.